A configuration warning in a third-party (3P) Claude Desktop deployment can come from a single lowercase letter in a key name. Starting with v1.25927.0 (2026-08-04), a configuration containing `enduserAttribution` continued to be accepted but had a warning recorded against it. That release fixed the spelling, and the name to use is `endUserAttribution`.